Match the workspace's region and use the AWS account that hosts your organization: those two location rules decide where an encryption key for Claude Platform on AWS belongs. Console users handle the region by changing to it in the AWS KMS console before they go to **Customer managed keys** and click **Create key**. People working from the AWS CLI supply it through the `--region` option of `aws kms create-key`. The key made this way is the one used for customer-managed encryption keys (CMEK).